**Could someone sketch a Python script that checks whether Claude API prompt caching hits on a repeated request?**

The pattern is called a cache probe: send one representative request twice, byte-identical, print four usage meters for both responses, and exit non-zero when the second shows no cache read. Below, `build_request` and `send` are placeholders for your project's own code, with `send` returning the response's usage as a dict.

```python
import sys

METERS = ("input_tokens", "cache_creation_input_tokens",
          "cache_read_input_tokens", "output_tokens")

request = build_request()  # built once, so both sends match
first = send(request)
second = send(request)

for label, usage in (("first", first), ("second", second)):
    print(label, {m: usage[m] for m in METERS})

if second["cache_read_input_tokens"] == 0:
    sys.exit(1)
```

Every run spends real tokens and may execute your project's tools. Use a scratch environment if they mutate state.